**"The last run didn't start because its environment couldn't be found or used."**

This **History** warning on a Claude Code cloud scheduled task (research preview) points to the cloud environment, which controls a task's network access, environment variables, and setup scripts. On the task's detail page, open the menu next to its name, select **Edit**, and look at the cloud environment selector. A reading of **Unavailable environment** means the environment was archived or your account no longer has it, so choose another and save. If the selector shows anything else, retry with **Run now**, or pick a different environment and save.